**Q: Moving our Claude for commerce shopping agent to another platform. Safe to reuse the model ID string as is?**

Check before you assume so. The Claude for commerce repository on GitHub (`anthropics/commerce-agents`) includes a deployment guide that answers two questions for every path: which model ID format the path expects, and where the path selects its platform. The paths are the blueprint's three implementations: Messages API, Claude Agent SDK, and Claude Managed Agents. Look up yours there before editing any configuration. Keep in mind that the Messages API and Agent SDK runtimes can target the Claude API, Amazon Bedrock, Claude Models on Google Cloud (Google managed), Microsoft Foundry, or your own gateway, while the Managed Agents path runs on the Claude API.